**Q: My Python code grabs the tool call with `response.content[1]` and it works most of the time, then randomly throws an IndexError. What's wrong?**

The fixed index is the problem. In a Claude API response, Claude doesn't always write text before the tool use block (the block in which it asks you to call a tool). When no text comes first, position 1 may not exist, and `response.content[1]` can raise an IndexError.

Look the block up by its type:

```python
tool_use = next(b for b in response.content if b.type == "tool_use")
```

This finds the first block whose type is `"tool_use"`, wherever it sits in the content list, so the code works whether or not Claude wrote any text ahead of it.